**Fixed Versus Variable: Comparing the Parts of `templates/viewer.html`**

When Claude uses the algorithmic-art skill from the anthropics/skills GitHub repository, it builds its interactive p5.js artwork on a template file, `templates/viewer.html`. The skill sorts the pieces of the resulting HTML artifact into two groups: FIXED parts, included exactly as shown, and VARIABLE parts, customized for each artwork.

| Area | FIXED | VARIABLE |
|---|---|---|
| Page | Layout structure: header, sidebar, main canvas area | None |
| Look of the interface | Anthropic branding: UI colors, fonts, gradients | None |
| Code | None | The entire p5.js algorithm (setup/draw/classes) and the parameters object |
| Sidebar: Seed | Seed display, Previous/Next buttons, Random button, jump-to-seed input with a Go button | None |
| Sidebar: Parameters | None | Number of controls, parameter names, slider min/max/step values, control types such as sliders or inputs |
| Sidebar: Colors | None | The whole block, which is optional |
| Sidebar: Actions | The Actions block | None |

The two groups serve different purposes. According to the skill, the fixed parts give users a consistent experience from one piece to the next. The variable parts express the unique vision, and the skill says that each artwork should have a unique algorithm and unique parameters.

Color falls on both sides of the line, which makes it easy to misread. Anthropic branding is fixed, yet the skill limits that requirement to the styling of the user interface. The colors inside the artwork are outside its reach, so an artwork does not have to use Anthropic's UI colors.